**Q: I've run plenty of RNA-seq elsewhere. Which nf-core/rnaseq flags cover pseudo-alignment, and how do I turn off trimming?**

Three parameters cover this, going by the common-parameter table for nf-core/rnaseq 3.22.2 in the nextflow-development skill of Anthropic's Bio-Research plugin.

- `--pseudo_aligner` has no default value. The table says to set it to `salmon` for pseudo-alignment only.
- `--skip_alignment` defaults to false, and its description is "Pseudo-alignment only".
- `--skip_trimming` also defaults to false, and it skips adapter trimming.

Since both skip flags start out false, neither alignment nor adapter trimming is skipped unless the run asks for it.